A network engineer at a shipping company sees developer laptops contacting `api.anthropic.com` when Claude fetches web pages in Code sessions, although the company's models run through a gateway. She wants that extra call to stop.

The call is Claude Code's Web Fetch domain check, and Claude Desktop on 3P can turn it off. The configuration key `skipWebFetchPreflight` disables the check against `api.anthropic.com` in Code sessions.

This key is passed directly to the Claude Code process like other always-applied keys, but it has an exception. A separately deployed Claude Code managed-settings file that sets `skipWebFetchPreflight` takes precedence over the desktop key. If she sets the key and the domain check continues, she should look for such a file on the laptops, because its value is the one that decides.